To send a PDF from disk to the Claude API with the Anthropic Java SDK, open the path with `Files.newInputStream`, state the content type, and call `upload` on the client's `files()` namespace. The wrapper that carries the stream and its content type into `FileUploadParams` is `MultipartField`. In the code, `client` is an `AnthropicClient`.

```java
import com.anthropic.core.MultipartField;
import com.anthropic.models.files.FileMetadata;
import com.anthropic.models.files.FileUploadParams;
import java.io.InputStream;
import java.nio.file.Files;
import java.nio.file.Paths;

FileUploadParams params = FileUploadParams.builder()
    .file(MultipartField.<InputStream>builder()
        .value(Files.newInputStream(Paths.get("/path/to/file.pdf")))
        .contentType("application/pdf")
        .build())
    .build();

FileMetadata fileMetadata = client.files().upload(params);
```